**Q: Install commands for Claude on Microsoft Foundry in C# and Go? I maintain services in both.**

Each language has something Foundry-specific to install. In C#, add the `Anthropic.Foundry` package:

```bash
dotnet add package Anthropic.Foundry
```

In Go, fetch the `foundry` package under the `v2` path of Anthropic's Go SDK:

```bash
go get github.com/anthropics/anthropic-sdk-go/v2/foundry
```

If the Go service will authenticate with Microsoft Entra ID, it also needs the Azure Identity library, `azidentity`, from the Azure SDK for Go:

```bash
go get github.com/Azure/azure-sdk-for-go/sdk/azidentity
```

Note the `v2` segment in the Anthropic import path and the capital `A` in `github.com/Azure` when typing these by hand.